Under two thirds of the cost per attempt is the ratio Anthropic measured between two Claude models on its internal agentic-coding benchmark. The more expensive side was Claude Fable 5.2 at `medium` effort, a figure taken from a single run. That level is below `high`, the Claude Fable 5.2 default on the Messages API. The less expensive side, at $0.84 USD per attempt, was Claude Opus 5.5 at its default `medium` effort.